**Does the self-hosted Claude Managed Agents server stop agents from force pushing?**

Since the server relays all Git traffic and checks which branches are allowed, I've been assuming it also rejects pushes that rewrite history. I was about to allow a branch my team shares.

**Answer:** That assumption is mistaken. In self-hosted Claude Managed Agents, agents can force push to any branch that you allow, and a force push can erase the branch's history. The `git.allowed_push_refs` setting decides which branches agents can push to, but it doesn't block force pushes on those branches. Only your Git host can block a force push. Before you allow that shared branch, protect it on the Git host, and do the same for your other important branches.